Partner suppliers of Lotte Homeshopping can get around-the-clock support instead of waiting for business hours. An AI assistant takes their quality assurance inquiries, validates their test documentation and walks them through regulatory requirements, with responses that stay consistent across interactions. Anthropic's enterprise AI transformation guide for retail says the assistant is powered by Claude through Sendbird and is called Moni.